**Resuming a multi-stage slash command after a failed step**

When one stage of a long Claude Code slash command fails, the user can pick up from the last stage that succeeded if the command has logged its progress. One way is to append a marker after every step to `.claude/deployment-checkpoints.log`, and to offer a resume command such as `/deployment-resume [last-successful-checkpoint]`. A deployment split into validation, build and deploy stages would write these lines:

```
echo "checkpoint:validation" >> .claude/deployment-checkpoints.log
echo "checkpoint:build" >> .claude/deployment-checkpoints.log
echo "checkpoint:deploy" >> .claude/deployment-checkpoints.log
```

The command-development skill of the plugin-dev plugin calls this "Checkpoint Recovery" in its advanced-workflows.md file.